**Routing logic that undermines its own prompt cache**

An application classifies each user question and turns on a lookup tool only for questions about current events. The requests go to the Claude API with prompt caching enabled. Whenever the tool's status flips, from off to on or from on to off, the system cache and the messages cache are invalidated. The tool responsible in this design is web search, since enabling or disabling it invalidates those two levels of the `tools` → `system` → `messages` hierarchy.